**`engines` in a marketplace plugin entry**

`engines` is a field of a plugin entry in Claude Code's `marketplace.json`. It must be an object, and its `claude-code` key must hold a version range:

```json
{
  "name": "my-plugin",
  "source": "./plugins/my-plugin",
  "engines": { "claude-code": ">=2.1.0" }
}
```

`claude plugin validate` grades the two possible mistakes differently. An `engines` value that is not an object gets a Warning. An `engines.claude-code` value that is not a version range gets an Error. At load time, Claude Code ignores the invalid value in either case.